# Choosing a deployment route for Claude for Excel

Claude for Excel, the add-in that brings Claude into Excel, can reach an organization's users by several routes. Three questions decide which one applies.

**Can users access the Office Store?** If the organization can turn on "Let users access the Office Store", use the standard route in the Microsoft 365 Admin Center. The setting is under Settings, Org Settings, User owned apps and services. With it on, open Settings, Integrated apps, Add-ins, search Microsoft AppSource for "Claude for Microsoft 365", and assign the add-in to the whole organization or to specific users or groups.

If that setting is disabled in your environment, deploy with the custom manifest XML file. Download the Excel manifest from https://pivot.claude.ai/manifest-excel.xml and upload it through the custom manifest deployment steps.

**How is the admin's role assigned?** Microsoft Entra Privileged Identity Management (PIM) can be used to activate admin roles, but the Integrated apps page does not recognize a role activated that way, and deployment fails. Microsoft tracks this known issue under ID 11126536. Deploy from an admin account that holds the required role as permanently active instead of PIM-eligible. Individual users can still install the add-in on their own.

**Where does the organization's AI traffic go?** When it is routed through Amazon Bedrock, Google Cloud Vertex AI, Microsoft Foundry, or an LLM gateway, the admin can deploy the add-in without individual Claude accounts.